**Worked example: three documents, one delivery, one revision**

Suppose a teacher's lesson is being delivered through the Word path of `k12-lesson-plan-creation`, a skill in anthropics/k12-teacher-skills. On this path the materials are editable Word files rendered from `lesson.json`. In this example, the `documents[]` array in `lesson.json` has three entries, with the `id` values `lesson_plan`, `student_materials` and `observation_template`.

**Rendering.** The skill has Claude run this command, where `$OUTPUT_DIR` is the output directory:

```bash
bash scripts/render_all.sh lesson.json "$OUTPUT_DIR"
```

Because the script writes one editable `.docx` per entry and names it by `id`, the directory gains `lesson_plan.docx`, `student_materials.docx` and `observation_template.docx`. Working files in `.html` and `lesson.json` form appear there as well.

**Delivery.** All three Word documents are presented together. The student materials and the observation template are attached before the lesson plan, which goes last: chat surfaces put the newest attachment on top, and that is where the skill wants the plan. In the accompanying message, "Word document" is the one format word Claude is permitted to use, and the `.html` files get neither a link nor a mention by name.

**Revision.** The teacher then asks for a change to the student materials. Opening `student_materials.docx` to alter it is off the table, as the skill says never to edit a generated document directly. Claude makes the edits of the skill's step 5d in `lesson.json` and repeats the same command, which re-renders all three documents. The skill describes the re-render as instant.